# Launch and sign-in problems in Claude Desktop on Linux

A successful installation of the Claude desktop app on Linux, which is in beta, still depends on two things at launch: the account that starts the app and the desktop's keyring.

The account must be a regular user. When `claude-desktop` is started as root, it exits with the message "Running as root without `--no-sandbox` is not supported". The remedy is to log in as a regular user and start the app from there.

The keyring is where Claude Desktop saves your sign-in. GNOME Keyring and KDE Wallet are two examples. The app needs to reach a keyring that is unlocked. If it can't, it shows "Your sign-in won't be saved on this device", and every launch requires signing in again. Three keyring situations have fixes.

On desktops other than KDE Plasma, there may be no keyring at all. This follows an installation with `--no-install-recommends` or a minimal image that skips recommended packages, where apt didn't install one. Add GNOME Keyring:

```bash
sudo apt install gnome-keyring
```

KDE Plasma can have the opposite problem. Plasma already includes KDE Wallet, and if GNOME Keyring is installed too, the two conflict. The notice can then appear although KDE Wallet works. Remove the extra keyring and restart the computer:

```bash
sudo apt remove gnome-keyring
```

In the third situation a keyring is installed but locked, and unlocking it is the fix.

Whichever fix you apply, restart Claude Desktop and sign in. Then quit and launch it a second time to confirm that it opens with you still signed in.